# Decision guide: which resource fits your stage of a Claude for nonprofits rollout

A Claude for nonprofits rollout moves through four self-paced phases: Foundation, Activation, Acceleration and Expansion. The right resource depends on the phase, the need and sometimes the plan.

**You need templates for change management.** Take "Driving adoption at your organization." This Foundation course provides templates that you can customize.

**You are on an Enterprise plan and are shaping the rollout.** Take "Deploying Claude Enterprise with confidence," which is meant for Enterprise plans and covers the five decisions that shape a rollout. It also belongs to Foundation, the technical setup and access phase.

**You want to know whether usage is spreading.** Open usage analytics, which can be viewed on Team and Enterprise plans. In Acceleration, the scaling and integration phase, watch three leading indicators: the share of users who are active weekly, the share of users with 10+ chats, and the project adoption percentage.

**You are looking for use cases or connectors.** The use case library and the MCP (Model Context Protocol) connector directory are both Acceleration resources.

**You want staff who can teach other staff.** Use the Claude train the trainer program, a self-paced course. It supports the internal train the trainer programs that organizations run in Expansion, the phase for advanced use cases and impact. The same phase calls for identifying further organizational functions that are interested in adopting Claude, and the case studies hub is a resource for it too.